A catering company's menu-costing chat keeps three lists in the browser: past conversations, message bubbles and boxes describing tool runs. Each has its own update code, and they drift out of step.

The spreadsheet analyst quickstart for Claude Managed Agents (beta) models this more simply. It is built from assistant-ui primitives and sits at `managed-agents/assistant-ui` in the `anthropics/claude-quickstarts` repository.

Its thread list is the sessions themselves. A session is a running agent instance that holds the transcript, so each past conversation corresponds to one session. The messages and tool cards both come from one reducer, a function that folds a sequence of events into display state, applied to the session event log.

For the catering app, that means listing sessions in the sidebar and replacing the separate bubble and tool-box code with a single reducer over the selected session's events.